**Questions and answers: Claude's training and two 2024 releases**

The answers below reflect the evaluation output in the Claude Cookbook guide "Retrieval augmented generation," which was published on July 2, 2024 and used the Claude Documentation as its knowledge base.

*Is the Claude model behind the API simply a pretrained language model?*

No. Pretrained large language models are initially trained on unlabeled text, and a model at that stage is not inherently good at following instructions or at being helpful. The Claude model available through the API, as described in July 2024, had been enhanced beyond pretraining through fine-tuning and RLHF, which turned a basic language model into a helpful assistant.

*Which tool was released to help people write prompts, and when?*

The Prompt Generator. It was introduced on May 10, 2024, with the purpose of helping users create high-quality prompts tailored to specific tasks.

*When did the Artifacts feature become available?*

Artifacts became available on June 20, 2024.

*Did a model arrive on that date too?*

Yes. Claude 3.5 Sonnet became available on the same day as Artifacts, June 20, 2024.

*In what order did these releases happen?*

The Prompt Generator came first, on May 10, 2024. Claude 3.5 Sonnet and Artifacts followed together on June 20, 2024.

*Someone in mid-2024 wanted help drafting a prompt for one particular task. Which of these releases fit?*

The Prompt Generator fit that need, because producing customized, high-quality prompts for specific tasks was its main purpose when it was introduced.